**We call `claude-haiku-5-5` for cheap tasks and `claude-opus-5-5` for hard ones. I figured the thinking prefix check was a beta for top-tier models only. Does Haiku skip it?**

Both of your models support it, and the feature is stable, not beta. The prefix check runs on requests that send thinking blocks back to a model with preserved thinking. It fails if `system`, `tools`, or an earlier message changed after a block was produced, or if a block between others was left out or moved.

The supported models are:

- `claude-fable-5-2`
- `claude-mythos-5-2`
- `claude-fable-5-1`
- `claude-mythos-5-1`
- `claude-opus-5-6`
- `claude-opus-5-5`
- `claude-sonnet-5-6`
- `claude-sonnet-5-5`
- `claude-haiku-5-5`

Whether a failed check returns a 400 error depends on the model, so handle both outcomes.